Claude Tag's web search is among the requests that domain entries, a Bundle's allow and block rules, don't cover in an Anthropic-hosted environment. It differs from the fetch tool, which the environment's network access setting controls: no network setting applies to search at all, because it runs on Anthropic's servers. Adding an entry through the Claude Tag API (beta, for Claude Enterprise organizations only) neither enables nor prevents it.